The `amazon-bedrock-invocationMetrics` frame is no longer yielded by Bedrock streams in the `anthropic` Python SDK 1.x, because event types that the SDK does not know are now skipped. No other affected frame is known. The consequence depends on the code: a filter written to discard the frame can be deleted, while logic that read invocation metrics from it stops getting them on 1.x. The SDK asks users in that second position to open an issue.